**Q: How often should a client prune old tool results? My Claude model isn't subject to the preserved-thinking check.**

A: Prune at natural boundaries, when a phase of work completes, and leave the history alone in between. Without the preserved-thinking check (which on other Claude models invalidates thinking blocks after a client-side rewrite of earlier turns), collapsing bulky tool results into one-line extracts still works. The cost to manage is prompt caching on the Claude API. Keep the message array you have already sent byte-identical from one prune to the next. Each prune then costs one cold cache miss. History that shifts on every request produces a new miss every turn. Confirm the model's status on Anthropic's Preserved thinking page, since the advice changes for models listed there.